Adobe CX Enterprise Coworker has a language limitation noted on its Claude marketplace listing. Under the label "Language Support", the listing states that AI Assistant is currently supported in English only. It also warns that inputs written in languages other than English may produce inconsistent or erroneous results.